**My table keeps only the last draft of each artifact**

*So I upsert artifacts from the Compliance API keyed on `id`, and earlier drafts vanish. The user definitely asked Claude for several rewrites. What am I missing?*

The revision identifier. An artifact is a versioned document that the assistant generates or updates in a claude.ai chat, and it can be revised across multiple assistant turns in that chat. In the Get chat messages response (Claude Enterprise organizations), every revision keeps the same artifact `id` and gets a new `version_id`.

Because your upsert uses `id`, each revision overwrites the one before it. Store one row per `version_id`, and keep `id` as the column that groups revisions of the same document. The `version_id` is also the value you pass when downloading an artifact's content.